Priya maintains the data pipelines at a state transportation agency that already uses Claude for Government. She would like Claude to work with her from the terminal, so she asks the help desk where to sign up.

The tool she is describing is the Claude Code command-line tool. In Claude for Government it is in early access, and an agency obtains it by contacting its Anthropic representative to request access. Priya's request therefore belongs with whoever manages the agency's relationship with Anthropic.

Access is only the first step. A tenant administrator or organization owner must still turn on the **Claude Code** switch under Product availability on the **Config** page, which is off by default. IT must also place managed settings on Priya's device so that it reaches the agency's Claude for Government sign-in.